**What mistakes does Anthropic's finance plugin tell you to look for in journal entries?**

Its journal-entry-prep skill lists 12 under the heading "Common Errors to Check For." In order, they are unbalanced entries, wrong period, wrong sign, duplicate entries, wrong account, missing reversal, stale accruals, round-number estimates, incorrect FX (foreign exchange) rates, missing intercompany elimination, capitalization errors and cut-off errors. Each comes with a one-line explanation; a missing reversal, for example, is an accrual not set to auto-reverse, which causes double-counting. The skill belongs to the Finance & Accounting plugin in the knowledge-work-plugins GitHub repository, and it says qualified financial professionals should review all entries before posting.